An operations engineer at a bike-rental company has started a shell script that stops two containers in the right order and bounces one whenever the other restarts. They link the fleet database to claude.ai.

The reference Docker Compose file for Claude Enterprise MCP tunnels already handles that ordering. These lines belong to the `tunnel-client` service:

```yaml
    command: ["connect", "--config=/etc/tunnel-client/config.yaml"]
    environment:
      TUNNEL_ID: ${TUNNEL_ID:?}
    depends_on:
      mcp-proxy: {condition: service_started, restart: true}
    volumes:
      - {type: bind, source: ./config/tunnel-client.yaml, target: /etc/tunnel-client/config.yaml, read_only: true, bind: {create_host_path: false}}
      - {type: bind, source: ./data/connect-token, target: /etc/tunnel-client/connect-token, read_only: true, bind: {create_host_path: false}}
```

Because of the `depends_on` entry, Compose shuts the client down ahead of the proxy (`mcp-proxy`) and restarts the client along with it. The client gets the tunnel's ID from its environment and reads two read-only files: its config and the connect token that an Owner created.